**Q: What goes in the green part of the contract-review SaaS sample?**

The green part is headed "Key terms to note," and in the worked SaaS example for the contract-review skill in Anthropic's Small Business plugin it lists four items from the fictional agreement. Payment is monthly and auto-charged, and service suspends immediately if the credit card is not kept current. Data can be exported at any time but for only 30 days after termination, so the export should be planned before cancellation. California law governs, with disputes going to Santa Clara County courts. The uptime SLA, or service level agreement, is 99.5% monthly, and its credits are issued as account credits, not cash.